While solving his own test questions against a customer-records connector, a sales-operations analyst notices that one of them can only be answered by first updating an account. He has to decide whether to keep it.

The MCP Server Evaluation Guide in Anthropic's mcp-builder skill settles it during verification, the stage where the author solves each question using the MCP server's tools. The guide says to flag any operations that require WRITE or DESTRUCTIVE actions, and then to remove every `<qa_pair>` that needs them. A `<qa_pair>` is the XML element holding one question and its answer in the evaluation file. This follows from the guide's requirement that evaluation questions be read-only and non-destructive. The analyst flags the account update and deletes that whole question-and-answer element from the file.